**Q: How far ahead does renewal-tracker look, and how does it rank things?**

Mode 2 of the renewal-tracker skill, part of the commercial-legal plugin in Anthropic's claude-for-legal repository, looks at the next 90 days by default. It measures days until the cancel-by deadline as `cancel_by_effective - today`, where `cancel_by_effective` is the last business day on which a cancellation notice is effective. Each deadline then goes into one of three urgency bands:

- Red: 0–13 days, including today
- Orange: 14–44 days
- Yellow: 45–89 days

Anything 90 or more days out sits outside the default window. The skill includes those deadlines only if the user passed `--horizon` beyond 90.